**Task 0 reference costs in the tau2-bench sanity check**

The tau2-bench reference file of the eval-audit-and-sweep skill, from Anthropic's "Picking the Right Model" workshop, gives two cost figures for task 0 to use in its pre-sweep sanity check. With no knobs set, haiku-4-5 runs ~$0.018. With adaptive thinking and high effort, opus-4-7 runs ~$0.12 on the same task. The file adds that anything in between with thinking/effort set means the environment variables (`TAU2_AGENT_THINKING` and `TAU2_AGENT_EFFORT`) didn't reach the call.